Claude Slides, which builds slide decks inside a conversation with Claude, produces better decks when Claude has more context. A good request states what the deck is for and who will read it, then supplies two things. The first is information: attached files such as a memo or meeting notes, or the name of the project or connected tool that holds them. The second is design: a past deck you like, attached to the request, or the name of your design system.